A configuration, in a measured latency search on a Claude API workload, is one combination of model, effort and thinking; the search sweeps those three settings together on the project's eval. The report shows every configuration under its results, not only the two that were chosen. Either form of display is acceptable: a plot or a table. This overview is separate from the options table, which has one row per lever and fills the "what was tried" part.